Employees, processes and products each get practical treatment from Anthropic in one guide. For employees, there are upskilling best practices using AI that matches the way the organization really operates. For processes heavy with information, examples show compression that keeps human-in-the-loop judgement and expertise intact. For products, the guidance concerns new capabilities that bring in revenue in addition to cutting cost. The guide, introduced April 30, 2026, is "Building AI agents for the enterprise."